Priya maintains a small in-house HTTP wrapper that her team uses to reach the Claude API. She is adding a function that checks on a bulk job and must decide which extra header fields it should let callers pass. The matching endpoint is Retrieve a Message Batch, `GET /v1/messages/batches/{message_batch_id}`, from the beta API reference. It lists three headers, and all three are optional:

- `anthropic-version`, a string, such as `2026-10-21`
- `anthropic-beta`, an array of `AnthropicBeta` values
- `anthropic-workspace-id`, a string

Her wrapper can treat the first and third as plain strings and the second as a list, and none has to be a required argument. Credentials are sent in addition to these: a call to `api.anthropic.com` carries `Authorization: Bearer $ANTHROPIC_API_KEY`.